**`actor.user_id` and `actor.service_account_id`**

`actor.user_id` and `actor.service_account_id` are where Claude's beta Usage and Cost Analytics API exposes the identity behind requests. They are read after grouping with `group_by[]=actor` or `actor_type`, which take over from the legacy Usage and Cost API's `group_by[]=account_id` and `group_by[]=service_account_id`. For filtering, `actor_ids[]` replaces both `account_ids[]` and `service_account_ids[]` and accepts the same tagged IDs. Two other parameters are renamed as well: `bucket_width` is now `time_bucket_width`, and `context_window[]` is now `context_windows[]`.